Beta status applies to four groups of Enterprise Admin API key scopes: Admin API project tags (`read:project_tags`, `write:project_tags`), the Admin API IP allowlist (`read:ip_allowlist`, `write:ip_allowlist`), the Connectors API (`read:connectors`, `write:connector_requests`), and the Claude Code Managed Settings API (`read:claude_code_managed_settings`, `write:claude_code_managed_settings`). Two individual capabilities inside other scopes are in beta as well: signing members out everywhere with `write:members`, and reading user preferences with `read:compliance_user_data`.